Instant Website by WeInc, a Claude marketplace plugin, styles each site for the kind of business it describes. Colours and fonts are suited to that business type, or the site uses the colour the user asks for. The site includes photos of similar businesses, and services, prices and opening hours each get their own section. The business's name and town appear in both the heading and the page title.